A freelance bookkeeper named Devon has a client who holds a dozen digital coins, several of them obscure. Devon wants to know what each one is worth right now, how large it is as an asset, how actively it trades, and where it stands among other coins, and he worries that the smaller ones will not be covered anywhere convenient.

According to its listing in the Claude marketplace, the CoinGecko connector for Claude provides real-time prices, market cap, trading volume and rank for 20,000+ coins. Market cap is the total market value of a coin, and trading volume is how much of it changes hands. Those four figures match Devon's four questions. After adding the connector to Claude, he can ask for the price, market cap, volume and rank of each coin his client holds, and the listing's stated coverage of more than 20,000 coins is the pool those lookups draw on.